`ant apply` is the command that the `claude-api` skill began recommending in Claude Code 2.1.282. The skill suggests it for one purpose: keeping Managed Agents resources as files under version control. The recommendation came as an update to the skill listed in the Claude Code changelog for that release.

```bash
ant apply
```